Halfway through organizing customer feedback with his AI assistant, a product manager realizes the next step is a change to the application's code. He isn't sure whether he has to spot that boundary himself every time.

According to Anthropic's Claude Cowork Product Guide, Claude Cowork itself will offer to launch a Claude Code session when it detects a coding task. The behavior follows from how the guide divides the work: Claude Cowork is best for file-and-context work across tools, while production code across a repo (a code repository) should be handed off to Claude Code.

The guide describes this as an offer, and it still lists knowing when to hand work off as a habit for the user. The product manager can keep the feedback work in Claude Cowork and accept the offer of a Claude Code session for the code change.